Messages API access to Claude's multilingual support, the handling of input and output in many languages, has the status Available for all models on seven platforms:

- Claude API
- Claude Platform on AWS
- Claude Models on Google Cloud (Anthropic managed)
- Claude Models on Google Cloud (Google managed)
- Amazon Bedrock
- Amazon Bedrock (bedrock-runtime)
- Microsoft Foundry

None of these seven platforms limits the capability to selected Claude models, and it is always on when requests go through the Messages API.